`setup` names the executable behind the setup component of MCP tunnels on Claude Platform, a research preview feature. It is bundled in the `mcp-proxy` image and has two documented subcommands. `init` attaches to or creates a tunnel and prepares its CA, server certificate and tunnel token. `renew-cert` issues a new server certificate from the stored CA. Under Compose, the subcommand follows the binary's name:

```bash
docker compose run --rm setup <subcommand>
```